**Design note: a change timeline for agent proxy rules and Slack reach**

This internal timeline draws on the Claude Compliance API (`GET /v1/compliance/activities`) and shows two things: edits to agent proxy rules, which decide what happens to a session's matching outbound requests, and additions to a Claude Code agent's presence in Slack.

**Ordering rule edits.** Rows come from `ccr_agent_proxy_rule_updated` and are sorted per `rule_id` by `version`, the rule's version once the update is applied. Each update adds exactly one, so a jump from 2 to 4 shows that the timeline is missing an update.

**Columns for rule edits.** Three enumerated fields are displayed as returned:

- `action`: "allow", "deny", "require_approval", "unspecified"
- `mode`: "disabled", "enforce", "shadow", "unspecified"
- `protocol`: "http", "mysql", "postgres", "ssh", "tcp", "unspecified"

A fourth column shows `path_pattern_count`, the number of request path prefixes or regular expressions narrowing the rule after the edit. The timeline renders 0 as "every path", since a bare zero could be misread as matching nothing.

**Two row types for Slack.** Assignments and extra access stay separate. `ccr_agent_slack_binding_created` means the agent became the dedicated agent of a channel or workspace, and its row is labeled "assigned". `ccr_agent_slack_access_scope_created` means the agent gained read or write access to a channel beyond its assigned one, and its row is labeled "additional access". Both rows show `agent_id` (like "cagt_01HX..."), `slack_team_id` (like "T01ABC...") and `slack_channel_id` (like "C01ABC..."), with an empty channel displayed as "entire workspace".

**Posting permission.** Access scope rows also display `can_write`. True appears as "read and post" and false as "read only", because the flag states whether posting messages is included in addition to reading.